After every color tweak, Yuki closes her conversation and starts another to see her animated background update. She doesn't have to. A Claude Code mod, a plugin that here draws a shader backdrop in the Desktop app's Code tab, loads when a session starts if it's saved under `~/.claude/skills/`, as hers is in `~/.claude/skills/glow/`. From then on, saving `glow.ts` (the GPU code) or `register.js` (the hooks) reloads the mod in the running session. If a change doesn't show within a few seconds, she sends a message to load it. Switching the effect off works differently: when she wants a plain window for a screen share, she moves `glow` out of `~/.claude/skills/` and starts a new session. The `Shader` element behind the effect requires Claude Code v2.1.326 or later in the Code tab.